**Briefing: etoro's "Know better" rebrand**

**What it was.** "Know better" is the new brand of etoro, the social trading and investing platform led by founder and CEO Yoni Assia. Taking a new brand across the world was one of four aims in the company's 2026 plan, alongside rebuilding the mobile app, launching a pro desktop platform for active traders, and opening an App Store to outside developers. All four had to work across trading, investing, wealth management, and neo-banking and stand up to regulators in multiple markets.

**Scope.** The rebrand reached more than 22 websites and the localized work beneath them, and it had to be compliant in every territory.

**Method.** etoro's teams worked with Curious Endeavor, their brand-implementation partner. Research and strategy ran on custom methods built with Claude. Implementation went through Claude Design, which was used to build pages and components in Figma.

**Compliance.** According to Anthropic's case study of etoro, compliance became part of how the work gets made instead of a final legal pass.

**Duration.** The launch took ten weeks versus 6+ months. In Assia's words, "What would normally take many months went from nothing to a working operation in about ten weeks."

**Rationale.** etoro's view was that selling an AI-first product only works if the company uses AI on its own work too. Assia had framed the product ambition as building "an intelligent financial ecosystem," and explicitly not "a trading app with AI added to it."

**Effect on staff.** Assia said: "AI didn't replace anyone. It gave etoro's marketing team better tools."